`{ mode: "auto" }` is what applies when an MCP (Model Context Protocol) server says nothing about how the model should use tools during sampling, the feature where the client produces LLM output for a server. To control tool use explicitly, the server sets the optional `toolChoice` field in its `sampling/createMessage` params. Sending that field to a client without a declared `ClientCapabilities.sampling.tools` capability leads to an error, which the client MUST return. Protocol version 2026-07-28 marks sampling deprecated under SEP-2577.